**Q: Claude API Workload Identity Federation: works with GitHub Actions and Kubernetes, right? Anything else?**

Yes, both work. Workload Identity Federation (WIF) lets a workload authenticate to the Claude API with a short-lived OIDC token from an identity provider you already run, in place of a long-lived API key. Anthropic names seven options that work with it: AWS IAM, Google Cloud, GitHub Actions, Kubernetes, Microsoft Entra ID, Okta, and SPIFFE. A GitHub Actions job and a service running on Kubernetes can therefore each authenticate through WIF, and so can workloads whose identities come from AWS IAM, Google Cloud, Microsoft Entra ID, Okta, or SPIFFE.